An IT administrator at a machining company already passes connector settings to sessions through the environment, and he would like the plant's overhead figure handled the same way instead of stored on a page.

The Claude for Manufacturing plugin offers this as its stricter route. He sets the rate variables, such as `MFG_BURDEN_RATE` or `MFG_LABOR_RATE`, in the environment the plant's Claude session runs in. The `onboarding` setup skill then confirms by name that the value is readable, saying for example "burden rate is set", and never confirms it by value. The plant profile records the rate's state as *set in environment*, with the variable name only:

```markdown
- **Labor rate:** set in environment (MFG_LABOR_RATE)
```

A variable wins whenever it is set. Plants that cannot set one, which includes every Cowork user, use the plant's rates file on a private page instead.